**Moving off the direct Claude API: does file support shrink on AWS or Google Cloud?**

*We've run on the Claude API for a while and use uploaded files in plain requests and in agent sessions. Procurement is looking at the AWS and Google options.*

It stays the same, provided you mean Claude Platform on AWS and Claude Models on Google Cloud (Anthropic managed). Those two and the Claude API have identical Files API support:

| API | Status | Models |
| --- | --- | --- |
| Messages API | Available | All models |
| Managed Agents | Available | All models |

On all three, a Messages request can name an uploaded file by `file_id`, and a Managed Agents session can mount it in the sandbox or refer to it in a `user.message` event.